`zoomSdk.drawWebView`, in Zoom Apps SDK camera mode, renders the app's home URL off-screen. The Zoom plugin's guide in Anthropic's knowledge-work-plugins repository recommends it for interactive overlays controlled from the sidebar app. The webview can cover the entire camera frame or just part of it. Below, `rtWidth` and `rtHeight` are the virtual camera frame's width and height.

```javascript
// Entire camera frame
await zoomSdk.drawWebView({
  x: 0, y: 0,
  width: rtWidth, height: rtHeight,
  zIndex: 2
});

// Bottom third
await zoomSdk.drawWebView({
  x: 0, y: rtHeight * 0.67,
  width: rtWidth, height: rtHeight * 0.33,
  zIndex: 2
});
```